**Worked example: thin research results in `/demand-draft`**

Suppose an in-house lawyer uses the `/demand-draft` skill from Anthropic's litigation-legal plugin to draft a breach notice, and the draft needs a case on one issue. The configured legal research tool is CourtListener, and the query comes back with almost nothing.

The skill's "no silent supplement" rule governs this moment. It tells Claude to report what was found and stop, and not to fill the gap from web search or model knowledge without asking. The prescribed message opens like this:

> The search returned [N] results from [tool]. Coverage appears thin for [issue].

Four options follow: (1) broaden the search query, (2) try a different research tool, (3) search the web, or (4) leave the `[CITE:___]` placeholder and stop. The lawyer decides whether lower-confidence sources are acceptable; the skill does not decide for them.

Say the lawyer picks option 3. Whatever the web search surfaces enters the draft tagged `[web search — verify]` and should be checked against a primary source before anyone relies on it. It sits beside differently labeled citations: one pulled through the connector reads `[CourtListener]` (others might read `[Westlaw]`, `[Trellis]`, `[Descrybe]` or a specific MCP tool name), one the lawyer put in the intake or seed template reads `[user provided]`, and one recalled from training data would read `[model knowledge — verify]`.

When checking begins, the citations marked `verify` go first, because the skill regards them as carrying higher fabrication risk than tool-retrieved ones. The tags are never stripped or collapsed, since they give the signer the quickest indication of what to verify before the letter goes out.